Claude Opus 5.6 carries a data retention requirement on Claude Platform: 30-day retention is mandatory unless Anthropic has authorized the organization to use this model with zero data retention. The rule is one of the changes that Claude Opus 5.6 introduces over Claude Opus 5.5. Claude Sonnet 5.6 picks up the other changes introduced with Claude Opus 5.6, but this one is the exception, and Claude Sonnet 5.6 does not require data retention.